# Reference: telling Claude's thinking-related error messages apart

Several Claude API error messages mention thinking blocks, and they call for different responses. This table is for models with preserved thinking, including `claude-fable-5-2`, `claude-mythos-5-2` and `claude-sonnet-5-6`. "The setting" is `thinking.block_binding.prefix_mismatch_behavior`, which needs the beta header `thinking-binding-controls-2026-08-01`.

| Text in the message | Meaning |
|---|---|
| "The block is bound to a different conversation" | A thinking block failed the prefix check. The cause sits earlier than the first block named. |
| "That setting requires the `thinking-binding-controls-2026-08-01` value in the `anthropic-beta` header." | Added to the error above when the request had no beta header. If you sent it, it didn't arrive; a proxy or library might have removed it. |
| Ends `block_binding: Extra inputs are not permitted` | The header didn't reach the API, or thinking is off. |
| Stops after "Invalid `signature` in `thinking` block", or says "cannot be modified" | A different error; the setting might not clear it. |
| Concerns `budget_tokens` | A different error; the setting might not clear it. |
| Concerns `temperature` or a prefilled reply | A different error; the setting might not clear it. |

## The sentence that names the change

Where the API can tell, the first error continues by identifying what changed. It may point to `system`, `tools`, the first differing message or block, missing or new content, or an earlier thinking block that is absent or out of order. Read it when debugging, and keep it out of string matching, since its wording isn't fixed.

## Recognizing the error in a program

The usual advice is not to match an error's text, and this error is the exception. All 400 errors share the type `invalid_request_error`, and this one carries no `error.details.error_code`, so only the `message` field identifies it. Match nothing but "The block is bound to a different conversation", as the remainder can change.